**Lab exercise: a Python script that audits a Message Batch**

*Goal.* Using the Anthropic Python SDK and the Message Batches API, pick a batch of asynchronous Messages requests, wait for it, and report how to handle each failure.

*Step 1.* Print the batches in your Workspace with the list endpoint and choose an `id`. The create response is the other place where an `id` appears. List results are paginated, but the SDK loads further pages whenever the loop needs them.

*Step 2.* Retrieve the batch once a minute until `processing_status` equals `"ended"`.

*Step 3.* Stream the results, because they can be large and streaming reads them in memory-efficient chunks, one result at a time.

```python
import time

import anthropic

client = anthropic.Anthropic()

for message_batch in client.messages.batches.list(limit=20):
    print(message_batch)

MESSAGE_BATCH_ID = input("Batch id: ")

while True:
    message_batch = client.messages.batches.retrieve(MESSAGE_BATCH_ID)
    if message_batch.processing_status == "ended":
        break
    time.sleep(60)

for result in client.messages.batches.results(MESSAGE_BATCH_ID):
    outcome = result.result
    match outcome.type:
        case "succeeded":
            print(f"OK {result.custom_id}")
        case "errored":
            if outcome.error.error.type == "invalid_request_error":
                print(f"Fix body {result.custom_id}")
            else:
                print(f"Retry {result.custom_id}")
        case "expired":
            print(f"Expired {result.custom_id}")
```

*Check your understanding.* Why does the `errored` case branch? When `outcome.error.error.type` is `invalid_request_error`, the request failed validation, and its body needs correcting before it is sent again. The script treats every other type as a server error, and such a request can be retried without changes.